A shared environment in Claude Managed Agents (beta) means shared configuration, not a shared machine. When several sessions reference one environment, each receives its own sandbox instance, and none of them share filesystem state. Environments also have no versioning. For an environment that is updated frequently, the developer should keep a record of the changes, since that record is how to tell which configuration each session used.